# Proving Exploitability in Model-Driven Security Scanning

A suspected vulnerability and a demonstrated one are different things. Anthropic addresses the gap in "Using LLMs to secure source code" (May 27, 2026), its guide to finding and fixing vulnerabilities with Claude Opus.

In static scanning, the model reads code and hypothesizes about what might break. It cannot test whether a path is reachable or whether a compensating control exists, so it might flag code-correctness bugs that are unexploitable and that the team does not care about. A sandbox, an isolated environment that runs the target, supplies the missing test. Anthropic reports that non-exploitable findings dropped significantly when teams built sandboxes in which the agent could compile code, run tests and detonate a proof of concept (PoC).

A PoC can be a script, a crashing input or a failing test. Where a sandbox exists, Anthropic advises having the discovery agent, the one searching for bugs, build it. The work helps that agent iterate and pin the finding down, and it leaves concrete evidence for the verification agent to evaluate. One offensive-security team made this its rule: a finding was a true positive only if the agent could build a PoC and run it on the test bed. Six weeks in, the team's assessment was that "the biggest efficacy lever has been giving the model test beds, live systems, and running the PoCs."

Two qualifications apply. First, a finding that the discovery agent cannot reproduce can still be reported, flagged as unproven, which keeps recall high. Second, a sandbox is not strictly necessary. Anthropic says frontier models are good at finding vulnerabilities from source code alone, which several teams, its own included, have found effective. Without a running target no PoC can prove a finding, so verification needs a larger time budget.